Choosing between Anthropic's spending-related APIs depends on whether the goal is a report or a limit. Figures for usage and cost, grouped by person or by time bucket, call for the Analytics APIs or the Usage and Cost Analytics API. A Claude Enterprise admin who instead needs to restrict a member's spend, trace the origin of an inherited cap, or answer someone asking for more should turn to the Spend Limits API.